**Cheap first attempts for an automated bug fixer**

A game studio's pipeline sends bug tickets to a Claude API agent, and a test suite reports whether each patch works. Every ticket gets the same expensive treatment, although many are simple.

Because the tests supply a usable failure signal, the studio can run everything at a low effort setting and re-run only the failures at a higher one. Effort scales thinking and tool-call depth on Claude models that expose the parameter, and it is set with `output_config.effort`. The procedure has three steps:

1. Attempt every ticket at a low setting such as `low`.
2. Run the tests on each patch.
3. Re-run the failed tickets at a higher setting.

In Anthropic's coding runs, this held or slightly beat the pass rate of running everything at the higher setting, for a little over half the cost, counting the failed cheap attempts. A checker or validator can serve where tests don't exist.